A "no changes recommended" finding in Claude API preserved-thinking work rests on two conditions that must hold together. The slice of captured conversations has to have replayed thinking on most turns, and none of that thinking may have been dropped. On models with the check, including Claude Haiku 5.5 and Opus 5.5+, thinking stays valid when the system prompt, tools and earlier messages go back unchanged. Meeting both conditions is a successful outcome, and the report should state it plainly.